**Someone told me fast mode makes Claude Mythos 5.2 exactly 2.5 times quicker at no extra cost. Accurate?**

Both parts need correcting. Fast mode launched for Claude Fable 5.2 and Claude Mythos 5.2 on November 9, 2026, with output up to 2.5x faster, so that figure was a maximum rather than a fixed gain. It also came at premium pricing.

The launch covered Messages API requests on these platforms:

- the Claude API
- Claude Models on Google Cloud (Anthropic managed)
- Claude Models on Google Cloud (Google managed)
- Microsoft Foundry, as a separate deployment

Claude Mythos 5.2 itself was available only to organizations verified through Anthropic's verification programs, such as the Cyber Verification Program.